`list_databases`, `get_database` and `create_database` are the three database-level tools in the Zite plugin for Claude, a marketplace plugin for managing and querying Zite data. As their names indicate, they list databases, get a database and create one. The plugin's tool list includes no tool for updating a database and none for deleting one.